**`aud: sts.amazonaws.com` marks the AWS-only token**

`aud: sts.amazonaws.com` is the audience of the IRSA (IAM roles for service accounts) token in an EKS pod. The EKS pod identity webhook projects it automatically on detecting the `eks.amazonaws.com/role-arn` annotation, and exposes its path as `AWS_WEB_IDENTITY_TOKEN_FILE`. Its uses are AWS role assumption and AWS API calls. Claude API Workload Identity Federation does not use it: the Anthropic exchange takes a second projected token, with `audience: https://api.anthropic.com`, mounted at a dedicated path.